**`session.error` in Bedrock sessions with S3 resources**

`session.error` is the event that reports certain failures in a Managed Agents session on Amazon Bedrock (beta API) when the session has an `s3_mount` or `s3_object` resource. It reports a failed mount, a failed copy, or a `working_directory` that cannot be created. That list is not exhaustive, since `session.error` events can report other causes too.